**I was talking to Claude about a rough week and a banner with helplines popped up. Did Claude decide to flag me?**

That banner did not come from Claude directly. A separate detection system surfaces it when a conversation touches on topics that may be related to emotional distress, suicidal thoughts, or self-harm. It contains crisis support resources, such as helplines or a safety plan tool, and it is there to make help easier to reach if you want it. It can appear when you don't need it, because Anthropic would rather offer support unnecessarily than miss someone who could use it. You can dismiss it if it doesn't feel relevant to your situation.